A freight broker's developer has just edited a config file for the service that connects Claude to her shipment-tracking tools. She wants to see the edited setup start before it takes a dispatcher's request.

With a Claude Enterprise MCP tunnel on a single Docker Compose host, the no-gap method begins that way. When its conditions hold, she starts a second Compose project with only the proxy in it, while the first project keeps serving. In the deployment directory she runs:

```bash
OLD=$(docker compose config | sed -n 's/^name: //p'); NEW=mcp-tunnel-$(date +%s)
docker compose -p "$NEW" up -d mcp-proxy && sleep 5 && docker compose -p "$NEW" logs mcp-proxy
```

The first line records the running project's name as `OLD` and builds a timestamped name as `NEW`. The second starts `mcp-proxy` alone and prints its log. She continues only if that log shows `mcp-proxy listening`, and she stays in the same shell.